A freelance developer, Wen, wants Claude to see both her code repository and her project tracker. She assumes only one outside service can be hooked up at a time, so she has been disconnecting one and reconnecting the other each morning.

The swapping is unnecessary. Claude can be connected to multiple remote MCP servers simultaneously. A remote MCP server is an internet-hosted server that exposes tools, prompts, and resources, and each one is added to Claude as its own Custom Connector. Wen opens Settings in Claude Desktop or Claude in the browser, clicks "Connectors", clicks "Add", selects "Add custom connector", enters the repository server's URL, and completes authentication. She then repeats those steps with the tracker server's URL. Both connections stay in place together. Each server should come from a trusted source, and she should review the permissions each one requests.